An architect's office manager has heard that the firm's AI assistant can run in the cloud, so she asks whether staff can uninstall the program on their laptops and still have it open drawings saved there. With Claude Cowork they cannot. According to Anthropic Deputy CISO Jason Clinton's CISO's guide to agentic AI, the desktop app remains required for local file access, browser use and computer use, because those capabilities reach the local machine directly and need the app to do so.

The reason lies in how the system is divided. Claude Cowork's full surface has two parts. One is an execution environment, possibly remote, that handles orchestration, MCP calls (calls to connectors) and outbound network requests. The other is a local bridge for file and screen access. Files on a laptop belong to the second part.